**I just wrote my first mod for Claude Code. Don't I have to sign in and open a session to run its tests? The machine I want to test on is offline.**

You don't. A mod is a Claude Code plugin whose code registers event handlers, and `claude plugin test [directory]` runs its tests from your shell. The command needs no session, no sign-in, and no network, so an offline machine works.

Pass the mod's directory as the argument. For a mod in `./first-mod`:

```bash
claude plugin test ./first-mod
```

The directory is optional and defaults to the current directory, so from inside the mod's folder, `claude plugin test` alone is enough.